**A board-game referee and its reused rulebook**

Players settle disputes by asking a bot that has an entire rulebook at the top of every request. The developer relies on the Claude API's prompt cache for that repeated text, and is now experimenting with thinking for tricky rulings. The assumption is that the two features have nothing to do with each other.

They are connected. The prompt cache can be invalidated when thinking is in use. What invalidates it is documented with thinking's context rules, next to how thinking counts against the context window and which earlier thinking blocks each model keeps. Extended thinking has caching rules of its own, kept with its budget and turn-structure rules.

Before the experiment goes live, the developer compares the bot's request pattern with the documented causes of invalidation, and reads the extended thinking caching rules too if the bot uses extended thinking.